An operations lead at a chain of garden centres is drawing up a list of what a conversational assistant would have to cover before his store managers try it: rotas, staff structure, leave and rules on working hours.

The Planday integration for Claude, available in early access, has four core capability areas that line up with his list. Scheduling lets a user view, create, assign and publish shifts by department, employee or date. Employees covers looking up staff groups, roles and department structures. Absence means checking live leave balances and reviewing policies. Compliance means checking working-time rules on a schedule. A store manager could therefore view one department's shifts for a chosen date, look up how that department is structured, check a colleague's leave balance, and check working-time rules on the schedule.